**Design note: consistent post-incident documents with Claude Cowork**

*Problem.* A support team wants a customer-facing postmortem after each incident, drafted before anyone forgets the details and consistent regardless of who handled the shift.

*Approach.* Claude Cowork's support incident postmortem use case, aimed at operations teams, has Claude build the review from the war-room record. The draft quantifies impact and assigns remediation owners. The support lead's job becomes editing and sending instead of writing from scratch.

*Consistency across people.* The team's standards live in a custom skill named `/incident-review`, saved from a Cowork task in which Claude was told the team's rules. The skill carries three things:

- the customer-postmortem template
- the tone guide
- the SLA-credit language, meaning the wording used for service-level agreement credits

Sharing that skill with teammates is what makes the output uniform. Every incident receives the same customer document, and it does not matter which support lead was on shift when the war room closed.

*Extension to other documents.* The pattern is not limited to the customer review. Three further post-incident documents fit the same approach:

1. internal retros
2. status-page updates
3. SLA-credit summaries

Each of these can be turned into a skill of its own, which the whole team then runs the same way. A team that starts with one incident and one customer review can therefore build up a set of skills for these four kinds of document.